**Worked Example: Comparing Vendor Proposals in Claude Cowork**

Claude Cowork is a version of Claude that carries out multi-step tasks for the user. It can do so because it reads and writes files on the user's computer and uses their connected work apps. One sample request in Anthropic's Claude Cowork product guide shows how a task proceeds.

**Step 1: The user describes an outcome.** The request is "compare these five vendor proposals." It states the result the user wants. Another request of the same kind in the guide is "build me a quarterly planning deck."

**Step 2: Claude plans the steps.** Working out how to get from the request to the finished comparison is Claude's part of the task.

**Step 3: Claude executes the plan.** Having laid out the steps, Claude runs them on the user's behalf.

**Step 4: Claude delivers something tangible.** The result arrives across the user's files and tools.

**What the result looks like.** Anthropic's guide says Claude Cowork produces polished output "with citations back to the real files and messages instead of plausible-sounding text assembled from nothing." Applied to the vendor comparison, that claim means the finished work would point back to the real files and messages it drew on.

The division of labor holds for the planning deck as well: the user names the outcome, and Claude handles planning, execution and delivery.